DevExpress Blazor Components is a plugin listed in the Claude marketplace. It bundles a set of DevExpress Blazor skills, and its listing names the areas they cover: AI Chat, charts, gauges, Grid, Treelist, Pivot Table, Scheduler, Combo Box, Ribbon and Toolbar. The marketplace files the plugin under two categories, Engineering and Code.